The Slop Test, which the outreach-composer skill in Anthropic's small-business plugin uses to review drafts, sets a word ceiling for each type of outreach message. A cold first touch is capped at 120 words. A follow-up is capped at 60 words. A warm or referral message may run to 150 words, and a post-meeting message may run to 100 words.